A customer's statement that a connector is set up is not enough for the Claude for Manufacturing plugin to report that connector as working, and a declaration in `.mcp.json` is not enough either. The test is whether the connector's tools exist in the current session and return for this account. The rule appears in `known-systems.md`, a reference file of the `custom-connector` skill, under the words "Reported live only when its tools exist in the session."